Noor is writing the code that carries out browser actions for a real-estate research agent, and she has reached the action that takes a picture of what is on screen. She asks which options she has to support. In Anthropic's beta Messages API, the browser tool `screenshot` captures the current browser viewport, the area of the page the browser is showing. Its input (`BetaBrowserScreenshotInput`) has a single field, an optional `tab_id`, so there is no region or size for her to handle. A call with no fields set looks like this:

```json
{
  "type": "tool_use",
  "id": "call_2",
  "name": "screenshot",
  "toolset_name": "browser",
  "input": {}
}
```

Cropping to part of the viewport belongs to a different tool, `zoom`.